An engineer on a Claude Team plan tells Rosa, the organization's Owner, that he can't link Linear to Claude. On Team and Enterprise plans, a connector (the link that lets Claude access and act in a service) that isn't already enabled must first be enabled for the organization by an Owner or Primary Owner. In Organization settings > Connectors, Rosa clicks "Browse connectors" at the bottom of the page, selects the connector from the list, and clicks "Add to your team."

Her step makes the connector available, but it doesn't automatically grant anyone access. The engineer, like each colleague, still needs to authenticate individually before using it. The alternative is auto-connect, available on Team and Enterprise plans, where one organization-wide authorization gives the team access on first login.